**Old risk reviews keep piling up in our database**

*We've run risk detection on self-hosted Claude Managed Agents for months, and nothing seems to get cleaned out, even for sessions we removed. Bug?*

It's the default behavior. Reviews live in your own database with no expiry, and deleting a session leaves its reviews in place. `risk_detection.retention_age` has no value by default, so nothing is deleted.

To remove reviews and past checks after a given age, set it in the settings file and apply the change:

```yaml
risk_detection:
  retention_age: 672h
```

Choose the value carefully. Deletion begins about a minute after you apply the change, and you can't undo it. Turning risk detection off afterward won't halt it either, because the deletion continues.